**I added `resource_attributes` to our Claude apps gateway config, but no session shows the labels. I assumed that key was all it took. What's missing?**

The key doesn't work alone. Sessions get the fixed OpenTelemetry labels from `telemetry.resource_attributes` only when `gateway.yaml` also sets two other options: `telemetry.forward_to`, which lists the collectors the gateway relays telemetry to, and `listen.public_url`, the gateway's public URL. Check that both are present.

Look at versions next. To set `telemetry.resource_attributes`, you need Claude Code v2.1.281 or later on every gateway replica, so upgrading only some of them isn't enough. The gateway reads `gateway.yaml` once, at startup, so an edit takes effect only after a restart.